Claude Haiku 5.5 is designed for high-volume, latency-sensitive work on Claude Platform. Four representative jobs are classification, routing, extraction, and subagent tasks. To serve them, the model supports adaptive thinking with the `effort` parameter, a context window of 1M tokens, and output of up to 128k tokens.